**Per-message effort: what it is and where it runs**

Per-message effort lets an application change Claude's effort level partway through a conversation. The application adds a `role: "system"` message that carries the new level in `output_config.effort` and leaves the request's top-level effort value alone, so the cached prompt prefix still matches. The feature belongs to the Messages API and is in beta. Only select models support it, and the supported set changes from one platform to the next.

Because it is a beta, requests must opt in with the beta header `mid-conversation-output-config-2026-07-01`. A beta header is how Anthropic opens experimental features and new model capabilities to developers before they join the standard API.

The Claude API supports ten models:

- Claude Fable 5.2 and Claude Fable 5.1
- Claude Mythos 5.2 and Claude Mythos 5.1
- Claude Opus 5.6, Claude Opus 5.5 and Claude Opus 5
- Claude Sonnet 5.6 and Claude Sonnet 5.5
- Claude Haiku 5.5

Three other offerings match that list exactly, also in beta: Claude Models on Google Cloud (Anthropic managed), Claude Models on Google Cloud (Google managed) and Microsoft Foundry (hosted on Anthropic). A conversation that lowers effort mid-stream on Claude Mythos 5.2 through the Claude API therefore uses a model that is supported on those three platforms as well.

Managed Agents is outside the feature altogether. Per-message effort is not available there, and a developer who wants a particular effort level for a Managed Agents session sets it by overriding the agent's model settings.